**Two ways to ask where Claude usage went**

"Where did the usage go?" means one thing to a finance lead and another to an engineer. Claude Platform answers the two with different features, and both were extended on December 16, 2026.

**The finance view: by tag.** The Usage and Cost Analytics API gained a breakdown of usage and cost by tag, for example a cost code. The breakdown covered projects and also the chats and sessions outside projects, so work under one cost code could be reported across both. It was released in beta for eligible Claude Enterprise organizations.

**The engineering view: by span.** API tracing exports spans that describe Claude API work, and two more kinds of model activity became visible in it:

- *Advisor tool calls.* Each call that the advisor tool makes to its model got an `anthropic.model_request` span, which carries the advisor's model and token usage.
- *Compactions.* Compactions in Claude Managed Agents sessions came under API tracing.

The second addition came with a migration task. A compaction's model and token usage were now on the spans for its model requests. A query that reads them from the compaction span, `anthropic.compaction`, looks in the old place and must be updated.

**Choosing between them**

| Question | Feature |
|---|---|
| What did one cost code spend across projects and other chats? | Usage and Cost Analytics API, tag breakdown (beta) |
| How many tokens did one advisor call use? | API tracing, `anthropic.model_request` span |
| Which model ran a compaction? | API tracing, the compaction's model request spans |